A developer of a ski-resort concierge bot is filling in a token template at her identity provider and wants a complete example to compare against. The token will prove her back end's identity to `auth.claude.com`.

In Claude Platform OAuth (beta), that JWT is the client assertion, and its payload needs five claims:

```json
{
  "iss": "https://idp.example.com",
  "sub": "workload:prod:claude-integration-backend",
  "aud": "https://auth.claude.com",
  "iat": 1791230000,
  "exp": 1791230300
}
```

`iss` is the identity provider's issuer URL, `sub` is the back end's subject, `iat` is when the provider issued the JWT, and `exp` is when it expires, 300 seconds later in this example. She shouldn't copy `aud` without checking it. The value must be her app's own **Expected audience**, which appears on the app's **Client authentication** tab.